A graduate student in epidemiology notices that his trial forecast runs code on his own Linux workstation. He assumes that nothing leaves the machine and asks a labmate whether that is right.

The assumption is wrong. The README of the clinical-trial-forecast skill, in Anthropic's anthropics/life-sciences repository, describes two ways data travels during a run. First, what the skill's agents read is sent to Anthropic; the README links to a page on how Claude Science works with your data. Second, any web search or connector that the user allows receives the agents' queries. The student controls that second path. A files-only run needs no website access, so he can refuse any website he did not expect. Because "files only" is an unenforced instruction, he can also turn off research connectors under Settings > Connectors. What the agents read still goes to Anthropic.